Some problems grow slowly and never page anyone, so no paging alert arrives to start an investigation. To catch them, have Claude look at the alerting dashboard on a schedule, compare it with how it stood at the previous check and investigate whatever is new. When nothing has changed, nothing is posted. The Claude Tag feature that provides this scheduled dashboard check is a routine.